Marcus, a platform engineer at an insurance software vendor, notices that @Claude uses a different model in the research channel than in the rest of Slack, and he wants to know where that choice comes from. The config-guide skill in Anthropic's claude-tag-troubleshoot plugin says that both the default model and the default environment are resolved first-non-empty. @Claude's configuration follows a chain from the channel agent scope to the workspace agent scope to the org-level agent, where an agent scope is an overlay bound to one channel or one workspace. For each of these two fields, the first scope in that chain that has a value set supplies it. Marcus checks the research channel's scope first. If its model field is empty, he looks at the workspace scope, and then at the org-level agent. He traces the environment the same way.